**Q: One of my siege workers got cut off, and its .partial.md file seems to hold a whole proof. My understanding is that /math-proof:siege won't count that as a result when finalizing. Correct?**

Correct. A `.partial.md` file, such as `DIR/r3_q{k}.partial.md`, holds the unfinished notes of an engine (a worker) that was cut off. The FINALIZE BRIEF in the math-proof plugin's siege skill treats these notes as unverified, so a proof found in one is "a lead to check, not a result." A cut-off verify report, `DIR/r3_verify.partial.md`, gets more specific handling. The gaps it lists are still worth checking. The absence of its final verdict, however, tells the judge nothing either way about whether the draft's main claim is proved.